**Separating a located miss from a skipped comparison**

Monitoring code for Claude API prompt caching should treat two kinds of diagnostic answer differently. One kind names a location (model, system, tools or message history) and tells the developer where two consecutive requests diverged. The other kind, `previous_message_not_found` or `unavailable`, means that the server compared nothing. The location is read on later turns from `diagnostics.cache_miss_reason.type`, which belongs to cache diagnostics, a feature that needs a `diagnostics` object on every request and a platform that has it.